**Q: We already have a chronology for this matter from an earlier run of litigation-legal's `/chronology`. If I run it again, I'd get some view of what changed, right?**

Right. When a prior chronology exists for the matter, the chronology skill in Anthropic's litigation-legal plugin (repository anthropics/claude-for-legal) increments the version number and presents you with a diff summary. There is also a confirmation step before the chronology is finalized. Events carry significance tags of 🔴, 🟡 or ⚪ according to the matter theory, and the skill has Claude ask you to check the 🔴 ones, in these words: "Here's what I built. Scan the 🔴 entries — anything I miscalled?"